`mcpdo connect` runs a stdio Model Context Protocol (MCP) server with the working directory and command resolution of the shell that issued `connect`. It does not use those of `mcpdod`, the background daemon that holds connections for the experimental `mcpdo` client. Relative paths and bare command names therefore mean what the user expects:

```bash
mcpdo connect node build/index.js
```

Here `node` and `build/index.js` resolve from the calling shell.